Suppose the saved version of your five-item benchmark describes an input as a paragraph from a draft but does not contain the paragraph itself. The fix is to ask Claude to write that input out in full and then save again. All five inputs should be visible as complete text. Claude Academy's beta course "AI Fluency for Scientists" has you catch this by checking the skill after Claude saves the personal benchmark.